**`max_tokens` as a stop reason on a tool turn**

The `stop_reason` value `max_tokens` is the signal to look for when tools use `eager_input_streaming` in the Claude API. If generation ends partway through a tool input, the Python SDK's tolerant parser returns a partial object instead of failing, so the object alone may not reveal the truncation. Reading the stop reason on the final message does.

```python
response = stream.get_final_message()
if response.stop_reason == "max_tokens":
    raise RuntimeError("tool input may be truncated")
```